A screenshot larger than the model's image limits is rejected by the API, and the Anthropic TypeScript SDK will not shrink it first, since it does no image resizing. Driver authors for the beta browser toolset (`browser_toolset_20260801`) therefore control the capture themselves. Take the visible viewport instead of the whole page and use a device scale factor of 1; otherwise convert the coordinates in your own code. The reason is the toolset's coordinate system, in which positions are viewport pixels within a full-viewport screenshot.